Traffic bound for an organization's own MCP servers could end up with a stranger if one particular credential of a Claude Enterprise MCP tunnel is copied. That credential is the connect token. Because a copy is enough to take those requests, the remedy begins with revoking the exposed token, continues with a check of the tunnel for changed certificates or tokens, and ends with fresh connect tokens rolled out wherever the old one was in use.